Overriding a header, not downgrading, is how Rust code calls Claude models numbered 4.6 or lower on Amazon Bedrock. Those models can return a 400 error for API version `2026-10-21`, and the Anthropic Rust SDK has no release from before it. After the two installs below, the client needs the value `bedrock-2023-05-31` in the header named `anthropic-version`.

```bash
cargo add anthropic --features bedrock
cargo add tokio --features macros,rt-multi-thread
```